**Two widths on one shared base**

A 700px maximum width marks the student handout and an 800px one marks the teacher guide:

```css
body{max-width:700px}
```

```css
body{max-width:800px;background:#fafaf8}
```

Both rules are layered on a common CSS block that uses Georgia serif. The handout's additions also cover the name line, response lines and printing, while the guide's cover a meta grid, tables and colored callouts. So that each document renders on its own, all styling lives in an inline `<style>` block and nothing external (CSS, fonts, scripts) is used. The specification belongs to Anthropic's `k12-check-for-understanding` skill in anthropics/k12-teacher-skills.